The `oncall-setup` skill in Anthropic's oncall-kit repository has the human, not Claude, paste each routine into the Slack channel in Phase 4 (Install). Routines belong to the channel and its members, who should see exactly what standing work says. At the final gate, Claude confirms the installed routines by listing the channel's standing work back. It then reminds the team to edit the routine in-channel to change when or where it runs, and to PR the repo to change how it works or its policy.